**Q: Several subagents are talking in one stream. How do I tell which one a message came from and match it to that subagent's task events?**

Read `agent_id`. Version 0.3.292 of the TypeScript Claude Agent SDK added it to the `assistant` and `user` messages that a subagent produces. Its value equals the `task_id` on that subagent's task events, so matching a message's `agent_id` against an event's `task_id` links the two.

The identifier also stays the same when the subagent is resumed. If you group messages by `agent_id`, a resumed subagent's new messages land in the same group as its earlier ones.